Video in Kenji's language-school app is sluggish, because his code builds every frame by setting pixels one call at a time with `SetPixel`.

The Zoom plugin's UI Integration Guide for Zoom Video SDK Windows, in anthropics/knowledge-work-plugins, uses `LockBits` instead, which locks a bitmap for direct memory access. The guide says this is 100x faster than `SetPixel`. Its WinForms wrapper method `ConvertYUVToBitmap` begins like this:

```cpp
Bitmap^ bitmap = gcnew Bitmap(width, height, PixelFormat::Format24bppRgb);

// Lock for direct memory access (100x faster than SetPixel)
BitmapData^ data = bitmap->LockBits(rect, ImageLockMode::WriteOnly, ...);
unsigned char* rgbPtr = (unsigned char*)data->Scan0.ToPointer();
```

The bitmap is created with `PixelFormat::Format24bppRgb` and locked with `ImageLockMode::WriteOnly`. The conversion loop then writes pixels through the pointer obtained from `Scan0`. Once every pixel is written, the method unlocks the bitmap before returning it:

```cpp
bitmap->UnlockBits(data);
return bitmap;
```